A legal news monitor restricts its lookups to hundreds of approved sites and logs every failure as "search broke". The team needs to know which failures point to its own configuration.

The web search tool on the Claude Messages API names the cause in the `error_code` of a `web_search_tool_result_error` object, delivered inside an HTTP 200 response. There are six codes:

- `request_too_large` means the search request is too big, typically because the domain filter list is long.
- `too_many_requests` means a rate limit was exceeded.
- `max_uses_exceeded` means the maximum number of tool uses was passed.
- `query_too_long` means the query is over the maximum length.
- `invalid_tool_input` means a search query parameter was invalid.
- `unavailable` means an internal error occurred.

Logging the code separates these cases. For this monitor, `request_too_large` suggests shortening `allowed_domains`, while `max_uses_exceeded` points to the `max_uses` setting on the tool.